Annotation artifacts are surface patterns in an eval's cases that let a trivial baseline score well without solving the task. Question length, keywords and option order are examples. To detect them, look at how a no-op or majority-class baseline performs. A score well above chance from such a baseline means that the eval is partly measuring the artifact.